**Q: If I remember correctly, the bar and pie examples in the strip profile skill share the same spot, the lower right of the slide. Correct?**

Yes. The fsi-strip-profile skill in the investment-banking plugin of Anthropic's anthropics/financial-services repository sizes both its horizontal bar example and its pie example for the bottom-right quadrant of a 4:3 slide, which is 10 inches wide and 7.5 inches tall. PptxGenJS measures in inches, and both charts use `x: 5.0, y: 4.1, w: 4.5, h: 3.0`. Labels are 10pt, and the chart title is 12pt bold. These are the position and font options in the horizontal bar example:

```javascript
{
  x: 5.0, y: 4.1, w: 4.5, h: 3.0,
  dataLabelFontSize: 10, catAxisLabelFontSize: 10, valAxisLabelFontSize: 10,
  title: 'Revenue by Geography', titleFontSize: 12, titleBold: true
}
```